**Q: We're on a Team plan, the Slack workspace is paired, and Claude says nothing when we tag it in a channel. I thought the subscription was all we needed?**

The plan qualifies you for Claude Tag, but there is a further prerequisite. On a Team plan, Claude Tag (Claude working in your team's Slack channels) won't answer in channels until your organization's usage balance is funded. Check whether that balance has been funded for the Claude organization that holds the Slack pairing. Teams that are still preparing their setup should treat a funded usage balance as something to arrange before they start.